**Q: I'm new to the Claude Messages API. When I parse the returned message, do I need to handle different values of `role`, like I do for the messages I send?**

You don't. The `role` field of the Message returned by POST `/v1/messages` gives the conversational role of the generated message, and it is always `"assistant"`. There is no case where the generated message comes back with the `user` role.

The variety is on the input side. The `messages` parameter holds the prior turns of the conversation, each an object with a `role` and `content`, and it can contain a single `user` message or several `user` and `assistant` messages. The model then generates the next message, which carries `role: "assistant"`.